Tomás manages a 12-person software agency and is drafting next year's tooling budget. He wants every person to have an AI coding tool, he wants to add and remove people himself, and he needs a price to put in the spreadsheet.

The Claude Team plan, as listed on Anthropic's Claude Code product page, fits a group of that size, since it is for teams of 2 to 150. It provides Claude Code, Anthropic's coding product, for every seat, along with self-serve seat management and up to $500 per month in pooled API credits. The price is $20 per seat per month if billed annually.

Three conditions belong in Tomás's notes. Usage limits apply, the $20 figure doesn't include applicable tax, and prices and plans are subject to change at Anthropic's discretion.